**Q: One number in my Claude Science results looks suspicious. Can Claude double-check itself, and if it passes can I skip my own check?**

Start by asking Claude how that number or figure was made. To have Claude check its work after it has run code with Claude Science, run the Reviewer from the chat's activity panel. The alternative is to turn on auto-review, which draws down your usage faster. In the new version of projects (beta), the Reviewer is in the thread's menu: select **Claude Science** (or **More**), then **Review**.

A review doesn't replace your own check. Claude can make mistakes, so verify any result yourself before you rely on it.